**Q: Checking something: in Anthropic's clinical-trial-protocol skill, the regulatory periods for keeping trial records are two years, but sponsors usually want far longer. Right?**

Right. The clinical-trial-protocol skill in the anthropics/healthcare repository gives three periods, each with its own starting point:

- Under ICH-GCP (Good Clinical Practice), the minimum is 2 years after the last approval of a marketing application, or longer per local regulations.
- For devices under 21 CFR 812.140, it is 2 years after the investigation is terminated or concluded.
- For drugs under 21 CFR 312.62, it is 2 years after the marketing application is approved or 2 years after the IND (investigational new drug application) is closed.

The sponsor specifies the exact period, typically 15-25 years. The skill's README says its protocols are not legal or regulatory advice.